Noor tests a local service over IPv6 and wants sandboxed commands in Claude Code to reach it on port 443. She typed the loopback address and the port together with only colons between them, and the entry does not work as she expected.

The address needs brackets. Claude Code 2.1.229 (August 12, 2026) made IPv6 literals in sandbox network domain lists bracketed, as in:

```
[::1]:443
```

Ambiguous spellings are enforced fail-closed, meaning the sandbox takes the restrictive side rather than the permissive one, and `/doctor` flags them. Noor runs `/doctor` to find any flagged entries in her network domain list, then rewrites each one with the IPv6 address inside square brackets and the port after the closing bracket.